`config.type` is the field of a Claude Managed Agents (beta) environment that sets the location of tool execution. With `"cloud"`, tools run in containers in Anthropic's infrastructure. With `"self_hosted"`, they run in your own infrastructure. The choice has a side effect: under `"self_hosted"`, resource mounting (`file`, `github_repository`) and memory stores behave differently than they do in the cloud.

```ts
config: { type: "cloud" }
config: { type: "self_hosted" }
```